Defeating implied-contract arguments is the reason US offer letters often say that employment is "at-will", meaning either side may end it without cause or notice, subject to statutory exceptions. That arrangement is the default in most US states and does not exist outside the US. This account of employment-at-will is the one given in Step 5 of the hiring-review skill, which belongs to the employment-legal plugin in Anthropic's claude-for-legal repository.